**How to set up and verify a Linear webhook**

A webhook has Linear send an HTTP request to your URL. These steps follow the Linear GraphQL API reference in the `linear-api` skill of Anthropic's claude-tag-plugins repository.

1. **Get the team's UUID if you will pass `teamId`.** A `teamId` input does not accept a key such as `ENG`, but the `team(id:)` query does:

```graphql
{ team(id: "ENG") { id key name } }
```

2. **Choose resource types.** `resourceTypes` takes values from this set: `Issue`, `Comment`, `Project`, `Cycle`, `IssueLabel`, `Reaction`, `ProjectUpdate`, `Document`, `Attachment` and `User`.

3. **Create the webhook.** The mutation has this signature, and like every Linear mutation it returns a `success` field that you should check:

```
webhookCreate(input: {url, teamId, allPublicTeams, resourceTypes, secret, enabled, label})
```

4. **Receive deliveries.** Each one arrives as a `POST` with a JSON body of this shape:

```
{ action, type, actor, data, updatedFrom, url, createdAt, organizationId, webhookId, webhookTimestamp }
```

5. **Verify each delivery.** The `Linear-Signature` header holds a hex-encoded HMAC-SHA256, a keyed hash, of the raw request body, with the webhook's `secret` as the key. Compute the same value over the raw body and compare it with the header.

6. **Maintain the webhook.** `webhooks(first)` lists webhooks and `webhook(id)` gets one. `webhookUpdate(id, input)` changes a webhook and `webhookDelete(id)` removes it.